Equipment, sites, tags and the relationships among them enter a Timebase Atlas domain as instances through instance maps. An instance map is a `.map.json` definition. Within the Timebase Atlas plugin on the Claude marketplace, whose listing describes Timebase Atlas as a knowledge graph for industrial data, the authoring of these maps is the task of the map-instances component.